**Q: Our hold notices go to employees, so I'd expect the litigation-legal skill to leave off the attorney work product header. Does it?**

Yes. The legal-hold skill in Anthropic's anthropics/claude-for-legal repository treats the notice as an external deliverable because it is sent to custodians. It says not to include this header on the outgoing notice:

```
PRIVILEGED & CONFIDENTIAL — ATTORNEY WORK PRODUCT — PREPARED AT THE DIRECTION OF COUNSEL
```

The notice uses the attorney-client marking from the template instead. In the skill's default template, that line reads:

```
[PRIVILEGED & CONFIDENTIAL — ATTORNEY-CLIENT COMMUNICATION]
```

The skill also says to confirm the correct marking for your jurisdiction and matter.